**The two live-thread settings for dynamic workflows**

`workflows.max_live_threads_per_run` applies to each new workflow run, while `workflows.max_live_threads` applies to all of a session's runs. Both are settings for dynamic workflows (beta) on a self-hosted Claude Managed Agents server, and lowering them lets fewer agents work at once. This shrinks the overrun past a session budget, because every running agent finishes its current model request when the budget is reached. Lower them in the settings file, then apply the change.